To confirm that Anthropic approved a customer for Enterprise Frontier Safeguards (EFS), a platform fetches the customer's user profile, because the Claude Console shows nothing for an approval. This Python SDK code retrieves the profile whose ID is in `profile_id`:

```python
client = anthropic.Anthropic()
profile = client.user_profiles.retrieve(profile_id)
print(profile.programs)
```

The HTTP endpoint is `GET /v1/user_profiles/{id}`. The value to read is `programs.efs` (`Programs.Efs` in C# and Go), and a customer with no EFS status has `null` there.